The build-connector skill belongs to Anthropic's Small Business plugin, which lives in the GitHub repository anthropics/knowledge-work-plugins. One of its reference files, `small-business/skills/build-connector/reference/gotchas.md`, is a list of failure modes for Claude to avoid when it connects a business owner's software tools. The file opens with a warning about them: "Several of these are security issues, and the owner will not be thinking about any of them."